The averages look good, yet a skill author suspects that some of his checks prove little. He wants written commentary on the results, beyond the numbers.

In the skill-creator skill of Anthropic's claude-plugins-official repository, `benchmark.json` from Benchmark mode has a top-level `notes` field with freeform observations from the analyzer. The schema's sample shows four kinds:

```json
"notes": [
  "Assertion 'Output is a PDF file' passes 100% in both configurations - may not differentiate skill value",
  "Eval 3 shows high variance (50% ± 40%) - may be flaky or model-dependent",
  "Without-skill runs consistently fail on table extraction expectations",
  "Skill adds 13s average execution time but improves pass rate by 50%"
]
```

The first sample matches his worry: a check that always passes with and without the skill may not show the skill's value. The others flag an unstable eval, expectations that fail without the skill, and a trade of time for pass rate.